Separate Google Cloud projects are the way to isolate Claude Managed Agents (beta) workloads on Claude Models on Google Cloud (Anthropic managed). Put workloads with different trust levels, along with the vaults that hold their credentials, in different projects. Splitting them across workspaces within one project is not enough, because a Google Cloud IAM role applies to every workspace that the project contains.